**Q: In the Desktop Steward plugin for Claude there's a lowercase item called `desktop-steward`. I assumed it was meant for PDFs and forms only, so requests like clearing disk space wouldn't count. Is that so?**

That assumption is too narrow. The `desktop-steward` component is described in the Claude marketplace listing as a way to "Work with files and paperwork on the user's computer through Desktop Steward." Its description says to use it when the user asks to tidy or sort a folder, find duplicate photos, free disk space, or find documents by topic, among other tasks. A request to clear disk space therefore falls within its stated uses. It is included alongside the Desktop Steward connector, which connects to `relay.desktopsteward.com`.